**One recording for both diagnosis and replay**

No separate test set has to be built for measuring lost reasoning on preserved-thinking models such as Opus 5.5, where editing earlier turns invalidates later `thinking` blocks. The conversations recorded to find those edits double as the slice replayed against the Claude API, and somewhere from ten to thirty of them is enough. Give every conversation its own file and write one request body on each line, using the `.jsonl` format.